**Q: Walk me through one iteration, please. What ends up in `messages` when my Claude agent is due a progress reminder, and what about the final step?**

**A:** Anthropic's Python example of this beta Claude API pattern appends up to three entries per step. First comes the assistant message with the complete `response.content`. Next is a user message holding the `tool_result` blocks. Last, only if due, is the reminder: a turn-scoped system message, whose instruction lasts until the next user message. On the final step, `stop_reason` isn't `"tool_use"`, so the loop exits with the assistant message as the last addition.

```python
messages.append({"role": "assistant", "content": response.content})
# collect tool_result blocks in results
if response.stop_reason != "tool_use":
    break
messages.append({"role": "user", "content": results})
if quiet_steps >= QUIET_LIMIT and reminders < MAX_REMINDERS:
    messages.append(
        {"role": "system", "content": REMINDER, "clear_at": "next_user_message"}
    )
```

`clear_at` uses the `mid-conversation-system-clear-at-2026-08-21` beta.